Vault `environment_variable` credentials are the first thing to check when an agent in a Claude Managed Agents cloud environment needs a secret. The agent's shell receives an opaque placeholder, and the real secret is substituted at egress, when the request leaves the environment. Because this is the first-class option for cloud environments, a host-side custom tool (a tool whose call your own process executes) is the alternative for cases where the credential doesn't fit. One such case is a self-hosted sandbox, where `environment_variable` credentials are not yet supported.